**Q: I added an `anthropic_workspace` resource on Claude Platform on AWS. Which region does it land in, and how do I start putting things in it?**

The new workspace is created in the region that the Anthropic Terraform provider block gives in `aws_region`. If the block says `us-west-2`, the workspace goes there.

Using it takes two configurations. In the first, apply the resource:

```hcl
resource "anthropic_workspace" "research" {
  name = "research"
}
```

Once that apply finishes, take the new workspace's ID and write it into `workspace_id` in the provider block of a second configuration. That second block needs the usual four arguments for this platform: `platform = "aws"`, `aws_region`, `aws_account_id` and `workspace_id`. Keep `aws_region` set to the region where the workspace was created.